**The eval check after a single-request timing**

The eval, a project's own test of answer quality, is still required after a Claude API latency change has been timed on one request. A timing reports how long the wait was and says nothing about whether the answers held up. A change that looked faster on a single request therefore has to meet the eval before anyone calls it a win. This applies to caching, shorter prompts and per-call settings alike.